AWS customers have two named ways to use Claude through AWS. The newly generally available one is Claude Platform on AWS, which brings the full set of Claude Platform features with AWS authentication and billing. When announcing it, Anthropic confirmed that the other option continues to be offered: Claude on Amazon Bedrock.